**Q: I typed "billing-tools" as my MCP tunnel's name and thought the address would be billing-tools.tunnel.anthropic.com. It isn't. What did I miss?**

Nothing went wrong. The name and the domain of an MCP tunnel on Claude Platform (research preview) are separate things. The domain is assigned automatically and has the form `abcd1234.tunnel.anthropic.com`. The name that you enter in the **Create tunnel** dialog box is a required label, and it identifies the tunnel in three places in the Claude Console: the tunnel list, the tunnel's detail page, and the agent MCP server picker. So "billing-tools" is what people see when picking MCP servers for an agent, while your deployment uses the assigned domain shown on the detail page.